A ferry operator's status server is sometimes offline for days during maintenance. When it returns, its collector has to pick up every Claude organization event recorded in the meantime.

The Compliance API Activity Feed handles this with a catch-up loop driven by two response fields: `has_more`, which says whether to keep paging, and `first_id`, which becomes the next `before_id` cursor.

```text
cursor = stored_cursor
loop:
  page = GET /v1/compliance/activities?before_id={cursor}&limit=5000
  store(page.data)
  if page.first_id is not null:
    cursor = page.first_id
  if not page.has_more: break
persist(cursor)
```

The null check keeps the previous cursor when a page has no `first_id`. `persist(cursor)` runs once, outside the loop, after `has_more` is `false`. A retry after a partial failure can re-deliver stored activities, so `store` should deduplicate on the activity `id`. The key needs the `read:compliance_activities` scope.